**Our Claude Platform org is cluttered with old workspaces and I'm about to archive a batch. My colleague says organization-scoped keys are immune since they don't belong to any workspace. True?**

Only partly. An organization-scoped key wasn't created for the workspace, but once the workspace is archived, that key can no longer act in it. Developer API keys created for the workspace are themselves archived within seconds. Archiving a Claude Platform workspace can't be undone, so check what still calls each workspace before you start.

Look out for the workspace named **Claude Code**, which Anthropic creates automatically when a member first signs in to Claude Code with a Claude Console account. Archive that one and members of your organization can no longer sign in to Claude Code through Console billing.